**Q: How does the browser get the meeting password and signature in the Zoom plugin's sample? I'd like to model my server route on it.**

The Pattern 3 example (REST API + Meeting SDK events) of the Zoom plugin in anthropics/knowledge-work-plugins exposes one backend endpoint, `GET /api/meetings/:meetingId/join`. It accepts a `role` query parameter that defaults to 0, the participant role. The route fetches the meeting from the Zoom API, generates the Meeting SDK signature (a JWT), and returns `meetingNumber`, `password`, `signature`, `sdkKey` and `topic` to the frontend. The core of the handler is:

```javascript
const { meetingId } = req.params;
const { role = 0 } = req.query;

const meeting = await getMeetingDetails(meetingId);
const signature = generateSignature(meeting.id, role);

res.json({
  meetingNumber: meeting.id,
  password: meeting.password,
  signature: signature,
  sdkKey: process.env.ZOOM_SDK_KEY,
  topic: meeting.topic
});
```

`getMeetingDetails` calls the Zoom API, and `generateSignature` builds the JWT.